**All our playbooks live in shared drives. I assumed Claude only works with files I download and upload by hand. Is that right?**

No, manual upload isn't the only route. If you enable the Google Drive integration, which is optional, Claude can pull your playbooks, templates and term lists directly from shared drives. Teams that keep documents elsewhere can connect Microsoft 365, Notion or Box accounts, or use other connectors to reach their documentation. When you're setting up a contract review Project in Claude, you can either add the documents yourself or connect your document storage so Claude accesses the reference materials directly.